**None, except plugins’ hosts** is how the in-app configuration window of Claude Desktop on third-party (3P) shows an empty **Allowed egress hosts** list. Before Claude Desktop 19.9903.0, the label read **Allow none**. The list reaches this state when its last host is removed. It then allows no host except those that a plugin declares for its command-line tool in the sandbox of Claude's virtual machine.